**Q: How are Zoom's granular webinar scopes named? Is there a pattern I can memorize?**

There is one. In `granular-scopes.md`, the OAuth reference file of the Zoom plugin in Anthropic's knowledge-work-plugins repository, webinar scopes take the form `webinar:<action>:<resource>`. The action is read, write, update or delete, and the resource names the thing being handled, such as a registrant or a poll.

Most webinar endpoints appear with three variants: a base scope with no suffix, a scope ending in `:admin`, and a scope ending in `:master`. Get a webinar registrant shows all three:

```
webinar:read:registrant
webinar:read:registrant:admin
webinar:read:registrant:master
```

The three-variant layout holds for most webinar endpoints but not every one, so check the specific row.